Consent from the people being called is required for outbound calling, as ThunderPhone states in its Claude marketplace listing. That requirement governs a feature that lets Claude dial out with an AI phone agent and run campaigns of calls, with controls to pause a campaign or stop it. The feature belongs to the ThunderPhone connector, which gives Claude the user's ThunderPhone workspace.